**`content` can be `[]` at the end of a Resumable Messages turn**

`content` omits any block that a response stopped inside, so the array may be empty in the last response of a turn. This applies to Resumable Messages, in beta on the Claude API with the `resumption-2026-10-08` header. The output of the unfinished block can still be read, either from `incomplete_content` or from that block's stream events, and the app may show it unless the stop is a `refusal`. An example fragment:

```json
"content": [],
"incomplete_content": [{ "type": "incomplete_text", "text": "An ind", "citations": null }]
```